**Q: A customer asked about adjusting their monthly spend cap, and our live Linked billing app has a name change awaiting approval. I thought the testing cap rules ended at launch?**

They come back while a change is unapproved. In the Claude Platform OAuth beta, editing a live Linked billing app's name, logo, homepage, or redirect URIs starts a review (unless your organization has invoiced billing). Until Anthropic approves that edit, any change to a customer's spend cap follows the rules for caps while testing. Under those rules, each person who links while an app isn't live has to set a monthly spend cap of $50 USD or less. The customer stays linked in the meantime, and requests billed to them keep working.